**Q: I don't want to take the agent's word that it was blocked. Is there an independent record in the NVIDIA OpenShell setup for Claude Managed Agents?**

OpenShell keeps its own log, which does not depend on what the agent says. The quickstart in `anthropics/claude-quickstarts` reads it like this, with the sandbox's name in `$sandbox`:

```sh
openshell logs "$sandbox" --source sandbox -n 500 | grep -E 'ALLOWED|DENIED' | grep -v SSH:
```

The log has one `ALLOWED` or `DENIED` line per connection and per request, giving the program, the destination and the reason. Two limits matter. Adding `--level warn` to `openshell logs` hides policy events, so leave it off. Filesystem denials are not logged, so a refused write to `/etc` will not appear there.